**Can I use an API call I already made as the dividing line when compacting? What goes on each side?**

Yes. In keep-tail compaction (beta on the Claude Messages API), the older side is exactly the `messages` that the earlier request carried. The kept side is everything your history gained afterward, starting with the reply to that request. In Python, with `sent` as a saved copy of those messages:

```python
recent = history[len(sent):]
summary = client.beta.messages.create(
    model="claude-opus-5-6",
    max_tokens=16000,
    betas=["compact-2026-09-04"],
    messages=sent,
    compaction={"type": "summarize"},
)
if summary.stop_reason == "compaction":
    history = [{"role": "assistant", "content": summary.content}, *recent]
```

On models with preserved thinking, this boundary meets the condition on where the cut may fall. Send the kept turns unchanged, thinking blocks included, and remember that their thinking stays valid only while every condition for kept thinking holds.